**Decision guide: getting deliverables out of Claude Managed Agents**

Claude Managed Agents (beta) offers three ways to retrieve files that an agent creates. The right one depends on where the sandbox runs and on whether session-scoped listing works for you.

| Situation | Retrieval method |
|---|---|
| Cloud sandbox, current SDK | Files API list with `scope_id`, then download |
| Cloud sandbox, `scope_id` filtering unavailable | Ask the agent to read the files back |
| Self-hosted sandbox | Collect the files yourself |

**Cloud sandbox with a current SDK.** This is the primary path. Anything the agent saves in `/mnt/session/outputs/` is captured by the Files API automatically, and it completes the bridge that file uploads begin: data travels in, artifacts travel out. The `scope_id` parameter, which restricts `files.list` to one session, requires `anthropic` >= 0.92.0 in Python or `@anthropic-ai/sdk` >= 0.88.0 in TypeScript. Earlier releases have no type for it.

**Cloud sandbox without a working filter.** If your SDK predates those versions or the endpoint returns an error, the conversation can carry the files instead. A follow-up `user.message` tells the agent to `read` each file in `/mnt/session/outputs/` and reply with what it contains, and the bodies arrive as `agent.message` text. Choose this only to get unblocked, since it handles text files alone and spends output tokens.

**Self-hosted sandbox.** With `config: {type: "self_hosted"}`, tools run in your own infrastructure. The `/mnt/session/outputs/` directory does not exist there, and the worker uploads no deliverables. Pick an output directory beneath the working directory, state its full path in the system prompt, and have your own code pick up the files.